Getting a Unity app into and out of a Zoom Video SDK session starts on the backend, where a short-lived Video SDK token is created. Unity then sets up the SDK wrapper's objects and binds its events, and it joins using a session name and a user identity. Callbacks from the SDK drive changes to the scene and UI. At the end, Unity leaves and cleanly disposes of the wrapper's resources. This five-step sequence is the primary implementation path given by the Unity Video SDK skill of the Zoom plugin in Anthropic's knowledge-work-plugins repository.